**Why does Claude's Compliance API have two different session paths, and how do I know which one to call?**

For Claude Enterprise organizations, sessions are split mainly by where they run. Use the local session endpoints, `/v1/compliance/apps/sessions/local`, for sessions running on users' machines. Use the remote session endpoints, `/v1/compliance/apps/sessions/remote`, for sessions running in the cloud in Anthropic-managed environments.

Two further cases belong to the remote family even when Anthropic-managed cloud is not the location. Claude Tag sessions (those started in Slack) that run on a self-hosted runner pool come back from the remote endpoints. So do sessions in the new projects experience, no matter where they run. Coverage of Claude Tag and the new projects experience is in beta.